Marcus manages a sales team and wants the clutter out of his Gmail, but he worries that a vague "delete the junk" could take a client's message with it. Claude in Chrome, Anthropic's browser extension, can do the scan. His prompt should say what to flag, what to leave alone, and how to show the results:

```
Find emails I likely don't need so I can review and bulk delete.

Flag these:
- Promotional emails from retailers/brands
- Newsletters I haven't opened in 3+ months
- Automated notifications (delivered shipping updates, expired calendar reminders)
- Marketing emails from SaaS products

Don't flag:
- Emails from actual people (not automated)
- Anything with attachments
- Anything from [my company domain]

Output: Show me the list organized by sender so I can review before deleting.
```

The "Don't flag" list excludes personal messages, attachments and company mail. Grouping by sender lets Marcus check everything before any deletion happens.